**`Plugins changed. Run /reload-plugins to activate.`**

Claude Code can show this message in an interactive terminal session when its sync of claude.ai plugins adds or removes a synced plugin (one turned on for your claude.ai account). The sync runs in the background, so it may complete after the session is already underway. You have two choices. Load the change now:

```
/reload-plugins
```

Or do nothing and let the change wait for the next start of Claude Code. Terminal syncing needs Claude Code v2.1.273 or later.